A disappointing result in Claude Code raises the question of whether to change the model or the effort level. Anthropic suggests diagnosing the failure first. A gap in knowledge calls for moving to a larger model, while insufficient trying calls for raising effort. The heuristic is stated as "didn't know enough → larger model; didn't try hard enough → higher effort" in the Anthropic webinar "Maximizing Value from Claude Code".